Priya rolls out Claude's desktop app to a publisher's editorial staff. The editors work on manuscripts and never program, and she would rather not field questions about a programming area they have no use for. The two web developers down the hall do want it.

Claude Desktop on 3P (third-party) controls this with the managed configuration key `isClaudeCodeForDesktopEnabled`, named "Allow Code" in the app. It is a boolean, available since version 1.2581.0, and it enables Code, the surface where Claude writes and runs code. Its default is `true`.

Priya therefore leaves the key out for the developers, who get Code by default, and sets it to `false` for the editors' devices. The key can be set in an MDM (device management) profile or the local configuration file, or returned from a bootstrap server, a server that delivers configuration to the app.